A computer science student building her first Claude Code plugin has written an instruction file and cannot tell which folder it belongs in. The skill-development skill in Anthropic's plugin-dev plugin gives the layout: skills live in the plugin's `skills/` directory, which sits alongside `.claude-plugin/` (holding `plugin.json`), `commands/` and `agents/`. Each skill gets its own subdirectory. For a plugin called `my-plugin` with a skill called `my-skill`, the paths are:

```
my-plugin/.claude-plugin/plugin.json
my-plugin/commands/
my-plugin/agents/
my-plugin/skills/my-skill/SKILL.md
my-plugin/skills/my-skill/references/
my-plugin/skills/my-skill/examples/
my-plugin/skills/my-skill/scripts/
```

Her file becomes `SKILL.md` inside its own folder under `skills/`. The location matters because Claude Code finds skills by scanning `skills/` for subdirectories that contain `SKILL.md`. She only needs to create the `references/`, `examples/` or `scripts/` directories that her skill actually uses.